Because compilation grades all of the translated code in the step that follows, the Claude Code Migration Kit keeps the compiler off while files are being translated. The rule changes only for migrations where Step 4 has been dissolved into the Step 3 loop; in that case a cheap referee runs inside the loop, and the rulebook's §0 says which one. Claude receives this instruction in `prompts/04-translation-kickoff.md`.